Every morning a release engineer has Claude Code hand off the same chore, sifting through noisy build output, while his main session runs on a large model for harder work. He wonders which model the chore is using.

The handoff goes to a subagent, a helper with its own context window that returns only its answer to the main session. Unless it has its own definition naming a model, a subagent runs on whatever the main session is running on, so the routine chore is using his large model.

Lydia Hallie's article "Maximizing the value of your Claude Code sessions" recommends giving a noisy job that is handed off over and over a subagent definition of its own, with:

```
model: haiku
```

The article names `sonnet` as the alternative value. A bigger model does more work on both input and output tokens, and the article suggests smaller ones for routine work.